**Q: We're deciding between letting Anthropic run our agent's tools and running them on our own machines. What actually shifts onto us if we pick the second?**

Securing the sandbox shifts onto you. In Claude Managed Agents (beta), the sandbox is where the agent's tools run, and its location decides who protects it. With a cloud environment, Anthropic secures it. With a self-hosted sandbox, you do, and that covers both isolation and hardening.

Two things stay the same whichever you pick: the compliance coverage of Managed Agents, and how long it keeps session history. Self-hosting is not a way to change either one. The recommended choice is cloud, unless the tools must run on infrastructure you control.